To have the model picker start on a model's 1M-context variant in a third-party (3P) Claude Desktop deployment, an administrator combines two settings. One is `supports1m`. The other was added to `inferenceModels` as a subfield on 2026-07-14, in v1.21459.0, and makes that variant the default pick when used alongside `supports1m`: `prefer1m`.